**The `container` and `tools` parameters in the Excel example**

In the Claude Skills Cookbook (skills/README.md in anthropics/claude-cookbooks), the `container` argument of `client.messages.create` names the Skill to load. The Excel example lists one entry of type `anthropic` with `skill_id` `xlsx` and version `latest`, and pairs it with the code execution tool `code_execution_20250825`. The request uses `claude-sonnet-5-5` with `max_tokens=4096`.

```python
response = client.messages.create(
    model="claude-sonnet-5-5",
    max_tokens=4096,
    container={
        "skills": [
            {"type": "anthropic", "skill_id": "xlsx", "version": "latest"}
        ]
    },
    tools=[{"type": "code_execution_20250825", "name": "code_execution"}],
    messages=[{
        "role": "user",
        "content": "Create an Excel file with a simple budget spreadsheet"
    }]
)
```